**`high`, the default effort level**

`high` is the default effort level on Claude Fable 5.1 and the recommended starting point. Four other levels exist: `low` and `medium` below it, `xhigh` and `max` above it. Effort is the main control for trading intelligence against latency and cost on this model. After establishing results at `high`, test the remaining levels against your own evals, particularly if latency and cost are higher than the task warrants.